**Before I present a prompt-caching projection for our Claude agent, is there an outside benchmark a reviewer would hold it against?**

Yes: Anthropic's published range for agent loops, which is a several-fold cost reduction at high cache hit rates. Use it as a sanity bound on your own estimate. A projection far beyond that range is a reason to recheck the inputs, such as whether unique per-request content got counted as cacheable or whether you used the right model's cache-read rate. The condition matters, because the range describes agent loops with high hit rates, and a payload-heavy or already cached workload can honestly come in much lower. Take the current figures from the Cost Optimization page, and treat them as directional.